When labeled data is scarce or poor in quality, or when intricate business rules decide which category applies, traditional machine learning classifiers have struggled. These are the conditions under which a large language model (LLM) such as Claude is a strong choice. An insurer with a few dozen labeled support tickets and fine distinctions between categories, such as billing questions versus billing complaints, fits the pattern. This reasoning comes from "Classification with Claude", a Claude Cookbook guide published May 19, 2024, which works through such an insurance case using the model `claude-haiku-5-5`.